`draining` marks an External Storage, the Admin API's record of a customer-owned bucket in Enterprise Frontier Safeguards (EFS, in beta), that no workspace uses now although at least one did earlier. The Claude Console shows it as Draining. Keep such a bucket, and keep Anthropic's access to it. The related status `active`, shown as Active, applies when one or more workspaces are set to use the bucket, and it can be reported before objects arrive.